**When Claude Code 2.1.275 asks, and when it proceeds: a comparison**

Several changes in Claude Code 2.1.275 moved the line between actions that need the user's approval and actions that do not.

| Situation | Behavior in 2.1.275 |
|---|---|
| Opening a pasted or attached image as a file | No permission prompt |
| A routine run saving data to, or republishing, an artifact the user can edit | Proceeds without asking |
| A routine run involving a public artifact, a first publish or a delete | Still asks |
| A classifier-approved Claude in Chrome call in auto mode | Skips the extension's per-site check |
| Claude apps gateway sign-in where the gateway names the account | User confirms before the credential is saved |

Images that a user pastes or attaches are now saved in a place where Claude can open them as files with no prompt, and this includes Desktop and VS Code.

The routine change covers both scheduled runs and runs started with Run now. An artifact is a page published through the Artifact tool, and the exemption reaches only artifacts that the user can edit.

In auto mode a classifier approves calls. For approved calls, Claude in Chrome now passes over the extension's per-site check, as bypass mode does. That change fixed the "Permission denied" error that `browser_batch` returned after a redirect.

Gateway sign-in moved in the other direction and gained a confirmation step. Once the gateway names the signed-in account, the user confirms it before the credential is stored, and `/status` displays it. The same version updated `/logout` for gateway sign-ins so that it also ends the session on gateways that advertise token revocation.